**`approve` and `deny` on `increase_requests()` (Anthropic Rust SDK)**

`approve` and `deny` are beta methods on `client.beta().organization().spend_limits().increase_requests()` in the Anthropic Rust SDK, and their return types are not the same. `approve(IncreaseRequestApproveParams)` sends `POST /v1/organizations/spend_limit_increase_requests/{spend_limit_increase_request_id}/approve` and returns `IncreaseRequestApproveResponse`. `deny(IncreaseRequestDenyParams)` sends `POST /v1/organizations/spend_limit_increase_requests/{spend_limit_increase_request_id}/deny` and returns `BetaSpendLimitIncreaseRequest`. Both act on one spend limit increase request, identified in the URL path.

```rust
// params: IncreaseRequestApproveParams
let approved = client
    .beta()
    .organization()
    .spend_limits()
    .increase_requests()
    .approve(params)
    .await; // IncreaseRequestApproveResponse
```